`--format` is a global flag of the Anthropic CLI (`ant`) that selects how a Claude API response is printed. It accepts seven values: `auto`, `json`, `jsonl`, `yaml`, `pretty`, `raw` and `explore`. The default is `auto`, which produces indented JSON, and `explore` is an interactive terminal UI (TUI). One exception to the default applies at a terminal, where list and retrieve commands run without `--format` open `explore`.

```sh
ant models list --format json
```